**Tier 1 SDK obligations and who gets deprecation warnings**

The Tier 1 SDK obligations in SEP-2596, the Model Context Protocol's feature lifecycle and deprecation policy created on 2026-04-17, place the deprecation warning inside official SDKs. The warning therefore reaches implementers through the SDK they build on. SEP-2596 acknowledges the limit of this approach: an implementer who does not use an official SDK and also does not read the changelog receives no warning before a feature is removed from the specification.